**Comparison: `agentpolicy promote` and `agentpolicy shrink`**

The openshell-policy quickstart in anthropics/claude-quickstarts has two commands that adjust a profile's starting policy, the `policy.yaml` that every new session of that kind of agent begins with. Both stay under the profile's ceiling, the signed limit on network access.

| | `agentpolicy promote --profile <name>` | `agentpolicy shrink --profile <name>` |
|---|---|---|
| What it prints | Grants that sessions were given and then used | Starting grants that no session used in the window, 14 days by default |
| Form | A diff of `policy.yaml`, proved inside the ceiling | A diff, printed the same way |
| Hazard | It alters what later sessions start with, on the word of the sessions that asked | A rule used less often than the window, such as a monthly job's, looks unused |
| Safeguard | A person reads the diff | Keep such a rule by not applying that part of the diff; the command refuses when the evidence has holes |

Promote's `--apply` flag works the plan out again and then writes it. For that reason, read `git diff` before committing.

The demo, `make demo`, exercises both commands. Promote prints the example.com grant as a diff because the first session used it, and the script applies it in place of a human reader. The second session then reads example.com with no proposal. Shrink shows which starting grants it would drop for disuse, and it declines when it has too little evidence for its window: missing evidence is not evidence of disuse.

One rule covers both. The quickstart's README says that neither command belongs on a schedule with `--apply`. They are run by hand, or a job opens a pull request containing the diff.